When a catering company retires a seasonal menu, its Ruby back office should check what it stored with Claude for that menu and then remove it. The developer has only ever uploaded files and wonders whether inspection and cleanup require raw HTTP requests.

They do not. The Claude Files API in the Anthropic Ruby SDK offers both operations on the same `client.files` object used for uploads. `client.files.retrieve_metadata` fetches a stored file's metadata, and `client.files.delete` removes a file. They sit alongside `upload`, `download` and `list`, giving five methods in all. For the catering tool, the retirement step can look up the old menu's metadata and then delete it, while `list` shows what remains. Since the Files API has left beta, none of these methods needs a beta header, as long as the SDK is at version 1.64.0 or newer.